**`recordings_list` (Zoom MCP server)**

`recordings_list` lists Zoom recordings by user and date. It is the first step of the recording-oriented retrieval path in the zoom-mcp skill, which is part of the partner-built Zoom plugin for Claude. The skill's example sets `userId` to "me", bounds the dates with `from` and `to`, and supplies a `page_size`:

```text
recordings_list
  userId: "me"
  from: "2026-03-01"
  to: "2026-03-06"
  page_size: 50
```